**Q: How do I cancel Claude Pro on iPhone? Also, what if I already deleted the app?**

For a Pro, Max, or Ultra plan bought through Claude for iOS, cancel inside the app:

1. Open the side menu.
2. Tap the gear or your initials at the bottom.
3. Tap "Billing."
4. Select "Manage subscription" and follow the cancellation prompts.

If the app is already gone from your device, you can unsubscribe by following Apple's App Store resource titled "If you want to cancel a subscription from Apple." Either way, finish at least 24 hours before your next billing date so you aren't charged for another period.